**Q: I installed our MCP Bundle in Claude Desktop this morning. Do my five teammates have it now too?**

They don't. Installing an MCP Bundle (`.mcpb`), a zip archive with a local MCP server and its `manifest.json`, is a per-user action. Each person installs it separately on their own system, and the server runs locally on that person's machine.

Your teammates each need to install the file, which they can do by double-clicking it, dragging it into the Claude Desktop window, or selecting it under **Settings > Extensions > Advanced settings > Install Extension…**. Team and Enterprise organizations also have controls for desktop extensions, such as uploads and the allowlist.